# Incident review: a retry that kept returning the same thinking error

A support assistant on `claude-sonnet-5-5`, a model with preserved thinking, calls the Claude Messages API through a proxy. One release began rewriting the `system` prompt partway through conversations. The API's prefix check, which verifies that the content ahead of a thinking block is unchanged since Claude produced it, rejected those requests with a 400 error: "The block is bound to a different conversation".

**What the handler did.** The code was written to send `anthropic-beta: thinking-binding-controls-2026-08-01` and `thinking.block_binding.prefix_mismatch_behavior: "error"` on all requests, the combination that makes a failure a 400 on every model. On this error it moved only the affected conversation to `"drop_block"`, saved that choice alongside the conversation for all its later requests, resent a single time, and wrote a log entry.

**What went wrong.** The resend failed with the identical error, which means the setting never got to the API. The logged message ended with this line:

```text
That setting requires the `thinking-binding-controls-2026-08-01` value in the `anthropic-beta` header.
```

The API appends that sentence when a request comes in without the beta header. Since the application did send it, the suspects were a proxy or a library removing it, and here the proxy was responsible.

**What helped.** Production code should log every one of these 400 errors and handle them so that the conversation continues. Those logs exposed the extra sentence. Leaving `prefix_mismatch_behavior` unset would have called for a different job: watching production traffic for failing thinking that reached Claude.

**Follow-up.** Once the proxy passed the header and the rewrite was removed, affected conversations ran on `"drop_block"`. To retire the setting, the team deletes the blocks being dropped and retains the thinking generated afterward. With no other change in place, those conversations pass under `"error"` again.